**Q: Before I trust my timing harness for Claude API changes, what conditions does it have to satisfy?**

Check four:

1. **Interleaved in one run.** The current and changed setups alternate within the same run. Latency varies with traffic load and time of day, so an earlier number isn't a valid baseline.
2. **Same tasks.** Both setups work through identical tasks.
3. **A representative client.** The requests come from a client that sees what production sees.
4. **A warm prompt cache.** The timed requests run with the cache already warm.

A harness that misses any of these can report a difference caused by the test conditions instead of the change. One that runs all the old requests first and all the new ones afterwards, for instance, fails the first condition even if it meets the other three.